A technical writer wants to give Claude a request with three separate points, one per line. Each time she presses the key she expects to start a new line, her half-finished message goes off to Claude. Her workaround has been drafting the text in a scratch file and pasting it in.

She is typing in the prompt box of the Claude Code extension for VS Code, the input area at the bottom of the chat panel. In that box, `Enter` sends the prompt, which explains the early submissions. To break the line without sending, she presses `Shift+Enter`. She can write her first point, press `Shift+Enter`, write the second and third the same way, and press `Enter` only when the whole request is ready.